**Q: Reconnected fine, dedupe works, yet my Claude Managed Agents run isn't moving and no permission request shows up on the PHP stream. What did I miss?**

Check the history for a paused tool call. A call whose evaluated permission is `ask` waits for your decision, and if it was emitted before the new stream opened, it appears only in the listed events. Any `ask` there with neither a confirmation nor a result still needs an allow or deny answer, the same as paused calls arriving live:

```php
use Anthropic\Beta\Sessions\Events\ManagedAgentsUserToolConfirmationEventParams;

$client->beta->sessions->events->send(
    $session->id,
    events: [
        ManagedAgentsUserToolConfirmationEventParams::with(
            result: approve($event) ? 'allow' : 'deny',
            toolUseID: $event->id,
        ),
    ],
);
```

`approve()` is your own function: ask a person or apply a rule, and deny when the run is unattended. The code needs PHP SDK 1.0.0 or later.